When a wholesale bakery's ordering agent hits trouble, the Java backend logs the single word "failed." The night manager cannot tell from that what went wrong or where retrying stands, and the developer has started searching chat text for the word "error."

Claude Managed Agents (beta) reports this in structured form. An error during processing produces a `session.error` event, which includes a typed `error` object, and that object contains a `retry_status`. The names vary by SDK language:

| Field | Java, PHP | C#, Go |
| --- | --- | --- |
| `error` | `error` | `Error` |
| `retry_status` | `retryStatus` | `RetryStatus` |

The bakery's Java handler should listen for `session.error`, read `error`, and log its `retryStatus` along with it. That replaces the text search. `session.error` is a different event from `session.status_terminated`, which is the one that says a session ended.